**Worked example: matching treasury questions to Atlar tool names**

A treasury analyst adds the Atlar connector to Claude from the Claude marketplace. Atlar is a treasury platform, and the connector allows Claude to query the analyst's live Atlar data, for example bank accounts, balances, cash flows, transactions, payments, forecasts and treasury policies. The analyst has several questions and reads through the connector's tool names to see which subjects they cover.

The first question is about bank accounts. The connector includes `search_accounts` and `get_account_groups`, and a third name, `query_external_accounts`, mentions accounts as well.

Next the analyst wants to look at one payment and one transaction. Each has its own tool name in the set: `get_payment_details` for the first and `get_transaction_details` for the second. A follow-up question about treasury policies corresponds to `get_treasury_policies`.

Investments come up after that. Three names fit the subject: `query_holdings`, `query_holding_activities` and `query_portfolios`. When the analyst turns to scenarios, the matching name is `query_scenarios`.

The last questions concern organizations and roles. For these the connector offers `query_entities`, `query_third_parties` and `query_roles`.

In all, the analyst has found thirteen tools. Five have names that start with `search_` or `get_`, and eight have names that start with `query_`. The pairings follow the wording of the tool names, and in every case the data that Claude queries is the live data held in Atlar.